While writing up a call, Sofia, a family law clinic student, starts adding her view that the client should push for a different custody schedule. She stops and asks herself whether that thought fits here.

The README for `client-comms/` in Anthropic's legal-clinic plugin (Claude for Law School Clinics) draws the line for her. It describes the communication log as a factual record of contact, not legal work product. Its instruction reads: "Keep substance in the log; keep strategy and analysis elsewhere." What the client said about the current schedule, and what Sofia told the client, is substance and goes in the case's `log.md`. Her judgment about what to pursue is strategy, so she removes it from the entry and keeps it outside the log.